Tomasz, a backend developer, has just finished building a small service that reads incoming prompts and approves or rejects them according to his employer's policy. He is ready to have Claude start calling it, and he needs to know who in the company's Enterprise organization can switch that on.

The feature he is building for is inference hooks, which is generally available on Claude Enterprise plans and has Claude send every prompt to an organization-hosted server for an allow or deny answer before generating a response. Inference hooks can be turned on and managed by the organization's Owners and Primary Owners. Tomasz's next step is to bring his service to someone who holds one of those two roles, both for enabling the hook and for later changes to how it is set up.